**Homegrown HTTP client adds `x-api-key` by default. Does it matter next to a bearer token?**

*For Linked billing customers I add their access token to the `Authorization` header, but our wrapper still attaches the company API key.*

It matters. When a request to the Claude API carries both an API key and a customer's OAuth access token, the key takes precedence. The request is authenticated as yours and isn't limited to the customer whose token rode along. One exception exists: on the Models endpoints, a request with both credentials can be refused.

For raw HTTP calls on a customer's behalf, send the token as a bearer token in `Authorization` and drop the `x-api-key` header entirely. These per-customer tokens come from Linked billing, which is part of the Claude Platform OAuth beta.